**Which Claude models support structured outputs? Some of my services still run 4.x models.**

Structured outputs, which make Claude's responses follow a schema, are supported on these models, grouped by family:

- **Fable:** `claude-fable-5-2`, `claude-fable-5-1`, `claude-fable-5`
- **Mythos:** `claude-mythos-5-2`, `claude-mythos-5-1`, `claude-mythos-5`, `claude-mythos-preview`
- **Opus:** `claude-opus-5-6`, `claude-opus-5-5`, `claude-opus-5`, `claude-opus-4-8`, `claude-opus-4-7`, `claude-opus-4-6`, `claude-opus-4-5-20251101`
- **Sonnet:** `claude-sonnet-5-6`, `claude-sonnet-5-5`, `claude-sonnet-5`, `claude-sonnet-4-6`
- **Haiku:** `claude-haiku-5-5`, `claude-haiku-4-5-20251001`

Several 4.x models qualify: the four Opus 4.x IDs above, `claude-sonnet-4-6`, and `claude-haiku-4-5-20251001`. Compare the exact model ID each service sends against this list.